Codebase-specific skills and extracted rules that Claude produces should be checked before later stages of a modernization depend on them. Refinement then happens by applying the workflow to small parts of the codebase, where reviewers look at three things: the resulting changes, the process the agents followed, and the evidence that the correctness conditions (the certificate) were satisfied. Anthropic's September 2026 code modernization guide assigns both kinds of review to subject-matter experts, or SMEs.